A developer on a screenwriting app has a working routine that collects a tool call's input from a streamed Claude response. Long scene drafts take a while to appear, so she plans to switch on faster delivery and assumes that the routine needs a rewrite.

It does not. Fine-grained tool streaming in the Claude Messages API, turned on by setting `eager_input_streaming` to `true` on a user-defined tool in a streaming request, follows the same accumulation contract as standard tool-use streaming. Her code still starts an empty string, appends each `partial_json` fragment, and parses at `content_block_stop`.

The difference lies in what she can assume about the finished string. With the field on, the server passes fragments along without validating them, so the joined text might not be valid JSON. Her existing loop stays, and the parse at the end needs a guard.